**Sessions that start on a timetable**

When an agent's sessions should begin at set times without a CreateSession call for each one, the Claude Managed Agents beta provides deployments. The timetable is written as cron, for instance `{"type": "cron", "expression": "0 20 * * 5", "timezone": "America/New_York"}`, and goes in the `schedule` field of the CreateDeployment body. That body must also carry `agent` and `environment_id`, its two required fields. Python and TypeScript callers use `client.beta.deployments.create`, and the SDK adds the `managed-agents-2026-04-01` beta header automatically.